**Our finance team is asking: if we pick the Anthropic managed option on Google Cloud, we'll get a separate invoice from Anthropic, won't we?**

Those charges show up on your Google Cloud bill, and the same is true of the other offering. The two differ in the billing route. Usage of Claude Models on Google Cloud (Anthropic managed) is billed through Google Cloud Marketplace, even though Anthropic operates the Claude API behind it. Usage of Claude Models on Google Cloud (Google managed) is billed by Google Cloud and counted as Agent Platform usage. So tell your finance team to expect Marketplace billing for the Anthropic managed offering and Agent Platform usage for the Google managed one.